Browser tools can be added to Claude Code either later or in the middle of a task. The later route is to add the Claude in Chrome extension and run `claude --chrome` in your shell. The mid-task route is a guided setup that opens the extension's install page; after the extension is added and connected, "Continue with browser tools" sends Claude back to the task in the browser. That guided setup starts from **Install extension** in the "Claude wants to use your browser" prompt.